Teams that want to launch website experiences sooner can combine flexible visual development tools with an MCP server that gives Claude a way to work directly in their site. This pairing, and the claim that it speeds up launches, comes from the Claude Marketplace listing for Webflow, the website platform that supplies both the visual tools and the server.